The `Authorization: Bearer` header is what the beta Claude Platform on AWS client sends when the credential it resolves is an API key. Two sources lead to it: the `api_key` argument (the Python name) and the `ANTHROPIC_AWS_API_KEY` environment variable. The other three sources lead to AWS Signature Version 4 (SigV4) request signing instead. They are an explicit access key with its secret key, a named profile given as `aws_profile`, and the default AWS credential provider chain.